**Q: Some of our Claude for Excel spans say `sandbox.function_freeze` is `off`, and others don't have it at all. Do we need to switch something on?**

No. A value of `off` needs no action. The attribute appears on `agent.query`, the root span that the Claude for M365 add-in sends to a custom OpenTelemetry collector for each user turn. It is `on` or `off` and shows whether an extra protection for the scripts Claude runs was active in that task pane.

Missing values have a simple cause: the attribute is not set until the task pane has run its first script, so turns that end before then do not carry it.